The README of Brand Voice, Tribe AI's plugin for Claude Cowork, opens with an argument for why the plugin exists. It says that the brand knowledge that makes a company recognizable "rarely lives anywhere useful." Its examples are a deck from 2022, a Confluence page untouched since the last rebrand, and the instincts of a few senior people. That knowledge, it argues, is what gets lost when sales reps generate outreach with AI and new hires produce content in their first week.